**First time setting up vaults for credentials on Claude Models on Google Cloud (Anthropic managed). What permissions exist, and which roles come with them?**

Vaults have seven Google Cloud IAM permissions. Five are limited to `roles/claude.user` and `roles/claude.admin`:

- `vaults.create`, for `POST /v1/vaults`
- `vaults.update`, for changing a vault and for creating, changing or deleting its credentials
- `vaults.archive`, for archiving a vault or a credential
- `vaults.delete`, for `DELETE /v1/vaults/{vault_id}`
- `vaults.verify`, for checking a stored MCP OAuth credential

The remaining two, `vaults.get` and `vaults.list`, are read-only. They're part of those same two roles and of `roles/claude.viewer`. To create your first vault and put a credential in it, you need the User or Admin role on the Google Cloud project.